Enterprise Frontier Safeguards starts Compliance API recording for a linked Claude Console organization, but it does not cover activities owned by the Claude Enterprise parent organization. Member sign-ins and group changes are examples. They go unrecorded while the parent's Compliance API is off, even when the people involved are members of the linked organization. Once the parent turns the Compliance API on, activity recording begins for every linked organization under it.